**Q: How does an MCP server tool get tied to its chart widget's HTML in the `build-mcp-app` template?**

Through the tool's `_meta` field. In the display-only chart template of the `build-mcp-app` skill, from the mcp-server-dev plugin in anthropics/claude-plugins-official, the server calls `registerAppTool` with four arguments: the server, the tool name, a config object and a handler. The config carries a `description`, an `inputSchema`, and `_meta.ui.resourceUri`, which points at the widget's HTML resource.

```typescript
registerAppTool(server, "show_chart", {
  description: "Render a revenue chart",
  inputSchema: { range: z.enum(["week", "month", "year"]) },
  _meta: { ui: { resourceUri: "ui://widgets/chart.html" } },
}, async ({ range }) => {
  const data = await fetchRevenue(range);
  return {
    content: [{
      type: "text",
      text: `Revenue is up ${data.change}% over the ${range}. Chart rendered.\n\n` +
            JSON.stringify(data.points),
    }],
  };
});
```

Here the tool is `show_chart`, and its widget is `ui://widgets/chart.html`.